A write-up that singles out the one segment behind most of a metric's movement is the goal, and a grid of every cut misses it. Claude Cowork gets there when the prompt supplies an order in which to search. The technique is to name the segments to try, as Claude Academy's metrics prompt does with "Segment by plan, platform, and signup source until you've isolated the driver."